Dana runs a two-van plumbing business and wants help estimating her quarterly taxes, but one of her accounts won't link up with Claude that afternoon. She wonders whether she has to wait.

She doesn't. The tax-season-organizer skill in Anthropic's small-business plugin has a connector query guide that defines a Desktop / CSV fallback. A connector is a link between Claude and a tool such as a ledger or payment processor. If any connector is unavailable, the skill tells Claude to ask the user for three exports:

1. A P&L (profit and loss report) from their ledger, as CSV
2. A transaction history from PayPal
3. A payout report from Stripe

Dana downloads the files and uploads them, and Claude reads them in place of the live connection. The plugin does not provide tax advice, so she and, where appropriate, a qualified professional should review the output.